**Can Rampify give me all the numbers for a single page at once?**

Yes. With the Rampify plugin in Claude, one call pulls every metric for a single page, including Google Search Console clicks, impressions and queries. You can also go wider and scan the site as a whole for SEO issues. So there are two modes: a site scan to find problems, and a one-page pull when you already know which URL you care about. Rampify is the SEO and AI search visibility plugin in the Claude marketplace.